**The `--bare` flag in Claude Code**

`--bare` is a flag for scripted `-p` calls that Claude Code 2.1.81 added on March 20, 2026. It skipped hooks, LSP (Language Server Protocol), plugin sync and skill directory walks, and it fully disabled auto-memory. OAuth and keychain authentication were disabled under `--bare`, so the flag required either `ANTHROPIC_API_KEY` or an `apiKeyHelper` supplied via `--settings`.